**Q: So MongoDB Atlas basically replaces the memory features in Claude Managed Agents, right? I pick one or the other?**

They are different things, and you do not have to choose. In the MongoDB Atlas cookbook for Claude Managed Agents, MongoDB is your operational data store and retrieval engine. It is the system of record, and your application controls it. In the fraud-review example, it holds the transactions the agent searches and the decisions the agent writes back. The memory features are something Managed Agents manages natively on the platform. The recipe treats the two as complementary, so using Atlas as the agent's system of record is not a substitute for platform memory.